**Q: I keep seeing `Freeze()` at the end of the WPF image code for the Zoom Video SDK. My guess is that it's about threading. Correct?**

That guess is right. In the WPF patterns of the Zoom plugin's UI Integration Guide for Zoom Video SDK Windows (Anthropic's knowledge-work-plugins repository), `Freeze()` makes the image thread-safe so that the frame can be passed across threads. Both ways of producing a WPF image end with it. The PNG-stream conversion calls it on a `BitmapImage`, and the direct-pixel approach calls it on a `WriteableBitmap`:

```csharp
bitmapImage.Freeze();  // Make thread-safe for WPF
```

```csharp
writeableBitmap.Freeze();  // Thread-safe
```

In the guide's WPF flow, the C# interop layer freezes the frame before firing its event, and `MainWindow` later displays that frame on the UI thread.